**Is the list of next steps at the end of a commercial-legal NDA triage always the same five options?**

Not necessarily. The nda-review skill in Anthropic's claude-for-legal repository tells Claude to end with the next-steps decision tree defined in the `## Outputs` section of the plugin's CLAUDE.md, and to customize the options to what the triage just produced. There are five default branches: draft the X, escalate, get more facts, watch and wait, and something else. The skill calls these "a starting point, not a lock-in." Choosing among the options belongs to the lawyer, or in the skill's words, "The tree is the output; the lawyer picks."